To see what a ceiling on generated tokens does to a coding agent, Anthropic gave Claude Opus 5.5, Claude Fable 5.1 and Claude Fable 5.2 roughly 130 repository tasks, one attempt apiece, in a plain API agent loop. The ceiling took three values: 16,384, 64,000 and 128,000 tokens. In the Opus 5.5 and Fable 5.2 runs, a turn that reached the ceiling finished the attempt there. This Anthropic-internal set is the repository-task benchmark behind the Claude Platform's output-cap figures.